**Steps to bind a verified Azure key to one Claude workspace? And how do I see it being used?**

On Claude Platform, you attach a customer-managed encryption key (CMEK) from the Data retention page in the Claude Console. Be certain first, since the step is irreversible: the key can't be removed or replaced, and deleting it leaves Anthropic unable to recover the protected data.

1. Choose the workspace in the dropdown menu at the top.
2. Pick the key under **Encryption key** and click **Save**.
3. Tick the checkbox confirming that you have read the CMEK documentation, then click **Confirm**.

**Workspace settings updated.** appears. After the key takes effect, Anthropic's calls to it show up in your cloud provider's audit log. For Azure Key Vault, that trail requires a diagnostic setting for the `AuditEvent` log category.